**The per-session Remote Control switch in Claude Desktop**

Each local or SSH session in the Claude Desktop Code tab has a **Remote Control** switch. Remote Control shows the session on your other devices, so turning the switch off keeps that one session off them. The `/remote-control` command doesn't disconnect a session that connected automatically at start. Typing it there leaves Remote Control on and shows this line:

```
Remote Control is already on. This session connected automatically when it started.
```

Click **Turn off** on that line to disconnect.